One participant in a Zoom Video SDK session can share a screen and a whiteboard simultaneously, while sending only one video stream. According to the Zoom plugin's guide to the Video SDK on Windows, this multi-share ability is the critical difference between subscribing to a share and subscribing to video. Since a user may have multiple active shares, each individual stream is represented by the object handed to the callback, an `IZoomVideoSDKShareAction`.